# Choosing between HTTP, MCP tool and command hooks in Claude Code

Claude Code hooks run your logic automatically on events such as `PreToolUse` or `SessionStart`. Where that logic lives, and when it has to run, points to the handler type.

**The logic is a web service: use `"type": "http"`.** Claude Code POSTs the hook's JSON input to the required `url` as `application/json`, and the service replies in the JSON output format that command hooks use. Errors are handled differently than for command hooks. This hook has a service check each Bash command, with a token drawn from the `MY_TOKEN` environment variable:

```json
{
  "hooks": {
    "PreToolUse": [
      {
        "matcher": "Bash",
        "hooks": [
          {
            "type": "http",
            "url": "https://hooks.example.com/pre-tool-use",
            "timeout": 30,
            "headers": { "Authorization": "Bearer $MY_TOKEN" },
            "allowedEnvVars": ["MY_TOKEN"]
          }
        ]
      }
    ]
  }
}
```

**The logic is already a tool on a configured MCP server: use `"type": "mcp_tool"`.** Supply `server` and `tool`, both required. Add `input` for arguments and `onFailure` (`"continue"` or `"block"`) when you need them.

**The session needs the result at launch: use `"type": "command"` on `SessionStart`.** An MCP tool hook cannot do this job. The launch-time `SessionStart`, even with `--continue` or `--resume`, fires before MCP servers are available to hooks, and so does every `Setup` event. Claude Code skips `mcp_tool` hooks on these without calling the tool, and the debug log records `mcp_tool hooks are not available for the 'SessionStart' hook event (no MCP client context)` or the equivalent message for `Setup`.

**The work belongs after `/clear` or a compaction: an MCP tool hook is an option.** `SessionStart` fires again at those points, and its `mcp_tool` hooks do run then.